An administrator who needs to manage the reusable policy bundles used by the @Claude chat agent starts at claude.ai, opens admin settings, selects **Claude in Slack**, and then goes to **Profiles**. According to the `config-guide` skill of `claude-tag-troubleshoot`, a Claude Code plugin in the GitHub repository `anthropics/claude-tag-plugins`, the bundles handled there are called identity profiles.